While wiring up a restaurant-menu generator so that franchises pay for their own AI usage, an engineer reaches a blank field in the token configuration: who is the token for? He is tempted to type in the address of the server it will be sent to.

The value isn't one to guess. For Linked billing, the beta Claude API feature where customers pay through their own Claude organization, the Claude Console supplies it. After an Admin picks the identity provider and matching rules on the OAuth app's **Client authentication** tab and clicks **Save**, the tab displays the **Expected audience**.

The identity provider must put exactly that value in the `aud` claim of each client assertion, the short-lived JWT that the back end sends to `auth.claude.com` to prove a request comes from the app.